**Google Docs Skills - Automations.app: An Overview**

Google Docs Skills - Automations.app is a plugin in the Claude marketplace. Its maker is Automations.app, and it bundles 12 skills for working with Google Docs. The marketplace listing describes their range as "briefs, SOPs, templates, meeting notes, client reports, tabs, review, sharing, accessibility, and read-only Docs API planning." SOP stands for standard operating procedure.

The listing carries the Verified developer tier. In the Claude marketplace, a Verified plugin is one that comes from a developer whose identity Anthropic has verified.

Each skill has a hyphenated name and a short statement of its job. Two of them correspond to the last items in the plugin's description, accessibility and API planning.

The first is `google-docs-accessibility-and-export`. According to the listing, it checks a Google Docs document on three counts: whether the structure is readable, whether the document is accessible, and whether it exports to a usable PDF or DOCX file.

The second, `google-docs-api-read-planning`, concerns the Google Docs API. The listing says that it plans or debugs authorized reads through that API. Its stated scope includes tab traversal, suggestions view and export boundaries. The skill is described in terms of reads, which agrees with the word "read-only" in the plugin's overall description, and the reads that it covers are authorized ones.